**Q: In a Claude Code cloud session with no GitHub CLI, can I just set `GH_HOST` to point the built-in `gh api` at a different host?**

No, that is refused as of Claude Code 2.1.290. The built-in `gh api` arrived in Claude Code 2.1.288 for cloud sessions whose image has no GitHub CLI. Version 2.1.290 then tightened how it picks a host: a host other than github.com set in `GH_HOST` or `GH_REPO` is now refused.

To reach another host, pass `--hostname` or use a full URL instead. Since 2.1.290, the built-in also writes a note to stderr about requests that go to hosts other than github.com.